Sidekick is an AI-enabled commerce assistant that Shopify built, according to an Anthropic customer case study, using Anthropic's Claude on Google Cloud. It draws on Shopify knowledge, context and data to give personalized support across a wide range of tasks. Merchants of all sizes talk to it through conversational AI with advanced reasoning capabilities, and it responds with expert-level commercial guidance. Shopify's aim in building it was to make it easier for merchants to get more done faster.